**`ENABLE_PROMPT_CACHING_1H`**

`ENABLE_PROMPT_CACHING_1H` is the environment variable that asks for a longer prompt cache lifetime in Claude Code on Claude Platform on AWS, the Anthropic-operated Claude API with AWS authentication. Setting it to `1` requests a TTL (time to live) of 1 hour in place of the 5-minute default. The variable does not switch caching on, since prompt caching is already enabled automatically. The longer lifetime has a cost: the API bills 1-hour cache writes at a higher rate.

```bash
export ENABLE_PROMPT_CACHING_1H=1
```